To declare an agent, a memory store, and a memory in Terraform for Claude Managed Agents on Amazon Bedrock, first point the Anthropic Terraform provider at an Amazon Bedrock project, which is what `workspace_id` in the provider block identifies on that platform. Then pick the Bedrock-specific beta types. The agent is `anthropic_beta_bedrock_agent`, the store is `anthropic_beta_bedrock_memory_store`, and the individual memory is `anthropic_beta_bedrock_memory`. The matching data sources are available alongside these resources.